Anthropic can decline to attach an AWS KMS key to your workspace on Claude Platform on AWS when two organization-level conditions for customer-managed encryption keys (CMEK) aren't both in place. Check them before you begin the setup. First, confirm that Anthropic has approved your organization for Access Transparency. Second, confirm that the Compliance API is switched on.